**Looking for a place to paste the token**

Tomasz, an integration engineer at a ticketing company, has spent an hour hunting for a field where he can hand a remote server his gateway's access token, so that its notifications arrive already logged in.

No such field exists. In the Events extension for the Model Context Protocol (MCP), as specified in SEP-3415 (created 2026-10-05, status Final), HMAC signing is the only authentication defined between the server and the webhook callback endpoint. The extension offers no way to pass through bearer tokens, perform an OAuth client-credentials grant, or attach OIDC identity tokens on the tenant's behalf. The proposal says these may be considered for a future revision if deployment experience warrants it.

Tomasz can instead register a forward proxy that his company controls as the callback. It verifies the HMAC on a public endpoint and then supplies the credentials his gateway expects.